**Q: I'm new to MCP and curious about how tools get organized. How often does the Progressive Disclosure group meet, how long does it run, and what do people talk about?**

The Progressive Disclosure Working Group of the Model Context Protocol (MCP) community holds a discussion meeting every week. Its length has not been fixed yet; the duration is still to be determined. The meeting serves three purposes: requirements alignment, approach review, and experimental findings. These tie into the group's mission of exploring how MCP primitives (Tools, Resources, Prompts and Tasks) might be organized beyond the flat lists that the protocol maintains. Notes from the group's synchronous calls are uploaded to GitHub Discussions for later reference.